`RUNBOOK.md` for the macOS Video SDK skill, part of the partner-built Zoom plugin for Claude in Anthropic's knowledge-work-plugins repository, states its own status plainly. It calls itself "an operational convention (recommended), not a required skill file." The skill is entered through a different file, `SKILL.md`. The runbook is therefore a recommended preflight companion for debugging Zoom Video SDK apps on macOS, while `SKILL.md` remains the entrypoint.